Every night, a Java job for a bike-rental company fetches a file from Claude Platform and stores it in a shared folder under the same name. The developer wants the new copy to overwrite yesterday's, and he wants the response closed even when the copy fails partway.

In the Anthropic Java SDK, `client.files().download(params)` returns a binary `com.anthropic.core.http.HttpResponse`. Opening it in a try-with-resources statement, the Java construct that closes a resource when the block ends, handles the cleanup. Inside the block, `Files.copy` writes `response.body()` to disk, and `StandardCopyOption.REPLACE_EXISTING` replaces the older file.

```java
try (HttpResponse response = client.files().download(params)) {
    Files.copy(
        response.body(),
        Paths.get(path),
        StandardCopyOption.REPLACE_EXISTING
    );
} catch (Exception e) {
    throw new RuntimeException(e);
}
```

Here `client` is an `AnthropicClient`, `params` identifies the file to download, and `path` is the destination. `Files`, `Paths` and `StandardCopyOption` come from `java.nio.file`.